**To try out my weekly Claude Managed Agents deployment, I was going to temporarily shorten its schedule. Better way?**

Leave the schedule alone and trigger a manual run:

```
POST /v1/deployments/{id}/run
```

It lets you test now instead of waiting for the first firing, and it doubles as the deployment's smoke test.

To see what the run produced, fetch the latest `deployment_runs` entry and take its `session_id`. That ID gives you the session's Console URL, and it scopes the artifact listing, shown here in Python form:

```python
files.list(scope_id=session_id)
```

Deployments are newer than the rest of Managed Agents, so confirm that your installed SDK exposes `client.beta.deployments` and `client.beta.deployment_runs` before writing calls against them.